Preconditions are not supported on any Claude Tag API request. When two callers change the same setting, or the instructions of the same Claude Tag Bundle, one after the other, the later write wins and replaces whatever changed since that caller's read. If the other change happens while your request is still running, your request can return a `409` conflict error instead. The API is in beta and available only to Claude Enterprise organizations.